**Our dashboard shows AI usage climbing every month. That means the rollout is working, right?**

Not by itself. Anthropic's article "Turning conversation into knowledge: how Slack builds human-agent teams," based on a conversation with Slack Chief Product Officer Jaime DeLanghe, recommends treating usage metrics as a pulse check rather than proof of value. Activity tells you that adoption is happening, not that it is working. The article says token usage "tells you the lights are on," which is important to know but not sufficient.

DeLanghe has faced a similar question since her early days at Slack, with message counts. "Sending messages might not actually mean that they're getting more out of Slack," she said. "More messages can mean people can't find what they need, or can't say what they mean the first time."